# FAQ: Claude Opus 4.5 for Developers on Amazon Bedrock

**Where does Amazon Bedrock serve Claude Opus 4.5?**
On the `bedrock-runtime` endpoint, which covers the InvokeModel and Converse APIs.

**Which string identifies the model there?**
`global.anthropic.claude-opus-4-5-20251101-v1:0`. It follows Bedrock's own ID style. A sample copied from a Claude API project will show `claude-opus-4-5-20251101` instead, which is the Claude API ID and a different string.

**Is Claude Platform on AWS the same listing?**
It is a separate platform entry with its own ID, the undated `claude-opus-4-5`, which Microsoft Foundry also uses.

**A colleague says Claude decides for itself how long to think. Does that describe this model?**
That describes adaptive thinking, in which the model chooses how much to think and effort steers the choice. Claude Fable 5.2, Claude Opus 5.6 and Claude Sonnet 5.6 keep adaptive thinking on at all times, and Claude Haiku 5.5 uses it as well. Claude Opus 4.5 has extended thinking, the manual `budget_tokens` mode of earlier models.

**How recent is the model's knowledge?**
Claude Opus 4.5 is most extensive and reliable through May 2025, its reliable knowledge cutoff. Training data runs three months further, to August 2025, so the two cutoffs are not interchangeable. Claude Opus 5.6 and Claude Sonnet 5.6 have reliable cutoffs of October 2026, and Claude Fable 5.2 and Claude Haiku 5.5 have June 2026.

**Should a new project start on Claude Opus 4.5?**
The model is deprecated, and the recommended replacement is Claude Opus 5.6.